**Omitted settings under `multiagent_20261001` and `coordinator`**

`multiagent_20261001` and `coordinator` are types for the `multiagent` block of a Claude Managed Agents (beta) agent, and they handle a setting left out of an update differently. With `multiagent_20261001` in both the stored block and the update, the omitted setting keeps its stored value. That holds at the top of the block and also inside `subagents` or `workflows`. With `coordinator` in either the stored block or the update, the omitted setting takes its default.